**Who decides whether Claude Tag can reach our GitHub or Datadog, and where is that set?**

That's handled by connectors. In Claude Tag, a connector defines a system Claude can reach and the credentials it uses there, for example GitHub, Drive, Datadog, or your organization's own APIs. An Owner or a Claude Tag admin sets connectors on the **Claude's connectors** tab and in bundles, both under **Claude's access** in the Claude Tag admin settings. There's one more role that can do it: a channel manager can set connectors for the channels assigned to them, working from that channel's Configure page. If Claude can't see a system in your channel, ask one of those people to add the connector.